**`otlpProtocol` in Claude Desktop on 3P**

`otlpProtocol` ("OTLP protocol") is an enum managed-configuration key for Claude Desktop on 3P (third-party deployments), available since version 1.2581.0. It sets the transport protocol for the OpenTelemetry exporters and accepts one of three values: `http/protobuf`, which is the default, `http/json`, or `grpc`. Selecting `grpc` does not move everything off HTTP. Some exports, such as the app's own events, still go over HTTP to the same endpoint.